Building custom video on the web with the Zoom Video SDK is supported by several official Zoom repositories. A minimal hello world is available as `videosdk-web-helloworld`, while the Web Video SDK sample is `videosdk-web-sample`. The NPM package for custom video itself is `videosdk-web`. These names come from the curated list of github.com/zoom repositories that the Zoom plugin carries in Anthropic's knowledge-work-plugins repository.